**Credentials that Managed Agents resources accept in Terraform**

On the Claude API, the Anthropic Terraform provider's Managed Agents resources, such as `anthropic_beta_agent` (a beta API type) and `anthropic_skill`, handle credentials as follows:

| Credential | Accepted? |
| --- | --- |
| Federation profile | Yes, if its rule has `workspace:developer`; no other scope works |
| Login | Yes, with the default scopes |
| Workspace-scoped Developer API key | Yes |
| Admin API key | No |

A login made with `--scope org:admin` has that scope in place of the defaults, so it lacks what these resources need.